**Test users and the publish step**

**Test users** is the list of people allowed to link a Linked billing OAuth app until the app is live. Linked billing belongs to Claude Platform OAuth, a Beta Service that might not be suitable for production use. You first run the whole flow with a test customer, a second Claude organization of yours, approved by someone on that list. When the test works, you publish the app so that your customers can link it.